**Support desk cheat sheet: four file complaints in Claude Managed Agents (beta)**

Each row pairs a report from a developer who runs sessions in a cloud environment with the check to make and the reply to give. A file resource is a Files API upload attached to a session, and `scope_id` is the `files.list` filter that restricts results to one session.

| Report | Check | Reply |
|---|---|---|
| "The agent says `/notes.txt` is missing." | Does the prompt repeat the resource's `mount_path` value? | The bare path holds nothing. Point the agent to `/mnt/session/uploads/notes.txt`. |
| "The agent cannot save its edits to my upload." | Is it writing to the mounted file? | Mounted files are read-only. The agent saves a modified version to a new path. |
| "My `scope_id` value is not accepted." | Was the session ID trimmed or reformatted? | The API validates the prefix. Send the value from `sessions.create()`, such as `sesn_011CZx...`, unaltered. |
| "I cannot filter by session at all." | Is the SDK too old to type `scope_id`, or does the endpoint return an error? | Use the stopgap below. |

On the first two reports, it helps to tell the developer that the working directory defaults to `/workspace`, which is a different place from the uploads directory.

*The stopgap.* The developer sends another `user.message` that asks the agent to `read` every file under `/mnt/session/outputs/` and return what each one contains. The bodies stream back as `agent.message` text. Binary files cannot travel this way, because the method works for text files only, and every returned body costs output tokens. Offer it to unblock the developer, and recommend a return to scoped listing and download as the regular route.